**What goes in the talking points part of a /pre-meeting doc? And would a note about the client's kid or an anniversary show up there?**

In the Claude for Financial Advisors pre-meeting template, the Talking Points & Anticipated Questions section holds plain-English talking points, firm insights or trends if they are available, and likely client questions, each paired with a suggested honest framing. The firm insights cover firm-wide trending topics, sentiment and referral opportunities, kept separate from the household's own "what changed". Personal notes belong elsewhere. Personal and relationship talking points live in the earlier Relationship Signals section, and the template says not to repeat them among the talking points.